**Equity lines in the initiating-coverage balance sheet?**

There are five: Common stock, Additional paid-in capital, Retained earnings, Treasury stock and Other equity. Treasury stock is the only one of them written in parentheses as a negative. This layout comes from the balance sheet template in Step 6 of Task 2 (Financial Modeling) of the initiating-coverage skill, in the equity-research plugin of anthropics/financial-services. Total Equity follows the five lines, and a combined Total Liabilities + Equity line comes after that. Trimmed to one year column, the template looks like this:

```
EQUITY
  Common stock          XX
  Additional paid-in    XX
  Retained earnings     XX
  Treasury stock        (XX)
  Other equity          XX
TOTAL EQUITY            XX

TOTAL LIAB + EQUITY     XX
```